An associate drafting a deal pitch wonders why her old data terminal can't answer a loosely worded question, while a chatbot that can answer it sometimes returns a wrong number. Anthropic's April 30, 2026 article on the startup Kepler explains both halves. In finance, every figure in a regulatory filing, deal pitch or research report needs to be verifiable against source documents. Traditional tools pull data but still need analysts to verify it; an analytics system can't interpret a freeform question, break it into steps, or work out that one metric requires three line items across specific fiscal periods. AI systems can do that interpretation, but they handle it in the same step as the computation, so the model generates the numbers and can make mistakes. Kepler's response was to pair Claude's interpretation with deterministic infrastructure that acts as a verification layer.